**How an MCP tunnel comes to trust the proxy's certificate**

Trust in a Claude Enterprise MCP tunnel rests on a certificate authority (CA) that the tunnel accepts, and on a server certificate from that CA. The component that needs the certificate is `mcp-proxy`, the proxy in the tunnel stack. An engineer can leave the creation of both items to the stack's setup component. Given an Owner's setup token, it generates them and registers the CA through the tunnel certificate API, a beta interface.